**`headersHelper` in a Claude Code marketplace plugin entry**

`headersHelper` is a string in a plugin entry of a Claude Code `marketplace.json`. Its value is a command that prints the entry's archive-download headers as one JSON object, and it's meant for a credential that expires. Two conditions apply: the entry must also set `"strict": false`, and the field requires Claude Code v2.1.238 or later. In this fragment, `print-archive-headers` stands in for the maintainer's own command.

```json
"strict": false,
"headersHelper": "print-archive-headers"
```